**Q: A colleague gave our Claude Sonnet 5.6 deployment in Microsoft Foundry a custom name. Should requests still say `claude-sonnet-5-6`?**

Send the deployment name. On Microsoft Foundry, the deployment name is the value a request uses to identify the model. Deployments default to the Claude API model ID, or to the alias where the model has one, so a Claude Sonnet 5.6 deployment left at its default is called `claude-sonnet-5-6` and the two values coincide. Once a deployment carries a different name, that name is what your requests need.

For retirement planning, Foundry follows the Claude API lifecycle schedule, unlike Amazon Bedrock, which sets its own dates.